**Can a CA we never wrote down explain an unfamiliar certificate on our MCP tunnel?**

*Claude Enterprise tunnel check. We lost a certificate authority a while ago and have no fingerprint for it.*

It can account for one certificate, and only when all three of these conditions hold:

1. One of the cases for an unprinted CA applies. These are a failed or unfinished replacement, a lost CA, a return to the old CA, or a once-connected install that prints nothing or a fingerprint missing from **Certificates**.
2. A running proxy might still serve that CA.
3. You have no record of its fingerprint.

The CA in question can be the old one or the new one. If any condition fails, the allowance doesn't apply.